**Q: Writing our offboarding runbook. Can I tick "fully signed out" for a Claude Enterprise member as soon as the API answers 200?**

Mostly. A 200 from `POST /v1/organizations/users/{user_id}/sign_out`, the beta Admin API endpoint that signs a Claude Enterprise member out everywhere, tells you that the sign-out completed. Two side steps fall outside that confirmation. One is wiping the list of browsers where the person chose to skip Claude's two-step verification. The other is deleting the push-notification registrations for their phones, desktop apps, and browsers, which happens asynchronously. Word the runbook item as "sign-out completed," and don't treat the status code as proof that those two cleanups have finished.